On Monday, an owner at a water utility mapped the Engineers directory group to a seat tier with a limited number of seats in Claude for Government. Later an inspector, who belongs to no mapped group, reported that his available Claude models had changed, though nobody edited his account.

Mapping a group to a tier with a seat limit can move other people off that tier. A seat tier sets a user's models and usage limits, and a reconciliation is the pass that re-evaluates users; adding a mapping starts a full one. At a reconciliation, provisioned users on the limited tier who are in no mapped group can be moved to another tier. The exception is the tier marked **New members start here**, where they stay.

Before adding such a mapping on the **Group mappings** page, an owner should check who already holds the tier outside any mapped group.